**Is there an attribute that says what kind of span I'm looking at?**

*Q: Claude Code traces. Need to group spans by kind using attributes only. Possible?*

Yes, use `span.type`. Every span that Claude Code exports through its OpenTelemetry tracing beta has this attribute, and its value matches the span's name. That lets you separate interaction spans (one user turn) from model request spans and tool spans with an attribute filter. All spans also carry the standard attributes of Claude Code telemetry. Beyond those shared fields, each kind of span adds its own: `claude_code.interaction` has `user_prompt_length`, for example, and `claude_code.llm_request` has `model` and token counts. Tracing has to be enabled first, since it is off by default.